Henrik, a systems administrator at a school district, is preparing to write a backup script with AI. He has been trying to name the one skill the job calls for and cannot settle on a single answer.

He doesn't need to. In the 4D Framework for AI Fluency, taught in Claude Academy's AI Fluency for Builders course, most real tasks involve more than one of the four competencies: Delegation, Description, Discernment, and Diligence.

His script could draw on all of them. Deciding that AI drafts the code while he keeps the backup schedule is Delegation. Explaining the requirements clearly is Description. Evaluating the draft before running it is Discernment. Testing the script and owning the outcome is Diligence. Before opening AI, Henrik writes down every competency that applies instead of choosing just one.